`count_tokens` sits on `client.messages` in the Anthropic Python SDK and measures a prompt ahead of the request that would send it for a reply. The call below supplies two arguments, `model` and `messages`. The returned object carries the number in its `input_tokens` attribute, which is 10 for this short greeting with `claude-opus-5-6`.

```python
from anthropic import Anthropic

client = Anthropic()

count = client.messages.count_tokens(
    model="claude-opus-5-6",
    messages=[{"role": "user", "content": "Hello, world"}],
)
print(count.input_tokens)  # 10
```